Alongside Anthropic's product analytics APIs sit two others with different jobs. The Usage and Cost Analytics API supplies token usage and cost data, and it serves Claude Console organizations and Claude Enterprise organizations alike. The Compliance API handles governance and auditing use cases, which involve individual user actions, raw activity events, and conversation content.